A beta header on Claude Platform opens up experimental features and new model capabilities before they are folded into the standard API. One example is `compact-2026-09-04`, which a Messages API request sends in order to use on-demand compaction. That feature, in beta on select models, has Claude return a summary of the conversation instead of a reply when the request includes the `compaction` parameter.